**Does Anthropic show how its own staff work with agents? I'd like real examples.**

It does. "Lessons from Anthropic on building effective human-agent teams" draws its examples from Anthropic's own teams. The piece describes how work with AI is moving from single-player to multiplayer. You can find it in the Claude Academy collection "Building effective human-agent teams," which is about people and AI agents working together as one team. It is listed under "Insights from companies building human-agent teams," next to a conversation about how Slack builds such teams, so you get a second company's view in the same place.